**Building a permissions table for our MCP gateway, one row per agent. What value from the self-hosted Claude Managed Agents token should be the lookup column?**

Use the `agent_id` claim. It holds the agent's ID in the API, a value like `agent_011CYm1BLqPXpQRk5khsSXrs`, and it is the claim on which a receiver bases each agent's access rules. The token is the short-lived JWT that your Managed Agents server signs and sends with the agent's MCP calls, so verify it first, then look up `agent_id` and accept the request only if a rule allows that ID.

Plan rows for subagents too. A subagent needs a rule for its own ID, so a row for the parent agent alone isn't enough.